`"end_turn"` on a Claude API on-demand compaction response (beta `compact-2026-09-04`) is not a success: it says the summarization call returned no text. `"refusal"` says the request was declined, which can happen because the call is held to the same safeguards as any other request. After a refusal, `stop_details` identifies the policy category behind it. For both `stop_reason` values, the application continues the conversation without a summary.